**Turning "it should work well" into numbers**

Leilani's manager asks when the Claude-based email sorter will be good enough to launch, and all she can say is that it seems fine. She needs quantitative success metrics, meaning numbers that can be measured and compared with a target. A reference answer in the evaluation set of the July 2024 Claude Cookbook guide "Retrieval augmented generation" names four: F1 score, accuracy, precision and recall.

It also says where targets should come from: industry benchmarks, prior experiments, AI research or expert knowledge. Leilani might pick F1 score, then set its target from an earlier trial of the sorter or from the judgment of experienced support staff. The list is not closed. The guide's judge, Claude 3.5 Sonnet, accepted an answer that added response time and toxicity, treating them as expansions on the reference.